Keeping development, staging and production apart means giving each its own ECS cluster, EFS filesystem and log groups, with resources isolated from the other environments. The Claude Code Agent demo does this by deploying one stack per environment, selected with `-c environment=...` and a value of dev, staging or prod:

```bash
cdk deploy -c environment=dev
```

This multi-environment deployment is a feature of the AWS CDK stack in the archived repository anthropics/riv2025-long-horizon-coding-agent-demo.